**Keeping a team informed without compiling updates**

Someone running a project from a Slack channel usually has three recurring chores: gathering status, writing digests, and chasing approvals on things like contracts, design reviews and pull requests. All three can be handed to Claude with Slack messages that mention `@Claude`. Claude then pulls the status, posts digests no one had to assemble, and stays on each pending item until it closes, so teammates no longer need to ask for updates. The product that does this in Slack is Claude Tag.